A new hire at a media company signs in on her first day, before anyone has added her to a team group. She can see every model, and none of the company's tool blocks apply to her.

The admin had written only group policies. In the Claude apps gateway, an authenticated user who matches no policy receives the gateway's defaults: every model in the catalog and no managed settings. Adding a `match: {}` catch-all as the last entry in `managed.policies` guarantees a default policy, since it matches every authenticated user.

That entry is also where organization-wide deny rules belong. A group policy matches only users whose token carries that group, so rules placed there miss people like the new hire. The admin moves the shared `permissions.deny` entries into `match: {}`.